Containers are down at a comic-book subscription service, where the secret for Claude's private link to the order tools may have leaked. Its agents and its chat backend still point at those tools, and the leaked secret hasn't been revoked.

For an MCP tunnel on Claude Platform (research preview), two steps follow the shutdown of the tunnel stack.

First, detach the upstream MCP servers, meaning the tool servers behind the tunnel. The team removes them from every Managed Agent session that uses them. It also stops passing their URLs in the `mcp_servers` block of its Messages API requests.

Second, archive the tunnel. This step deals with the leaked secret, since archiving invalidates the tunnel token and also detaches the domain. The team can archive from the **MCP tunnels** list in the Claude Console or do it over the API. Reporting to Anthropic support comes next.